**Bold headings, colored code words and barred quotes in a mod's pane**

When a Claude Code mod's pane shows a bold title with no `#` in front of it, a colored word with no backticks around it, and an italic line with a bar down its left side, that look matches the `Markdown` element. The title came from a heading, the colored word from inline code, and the barred line from a quote. A pane is a sidebar beside the transcript in a wide fullscreen terminal, or otherwise a framed region above the prompt. The mod passes the raw syntax in JavaScript through `text`:

```javascript
Markdown({ text: '## Title\n\nUse `flag` here.\n\n> A quote' })
```